`filesystem.allowWrite` in Anthropic Sandbox Runtime (srt) is the array of paths a sandboxed process may write to, and an empty array means no write access. `filesystem.denyWrite` removes write access within those allowed paths and takes precedence over `allowWrite`. This is the opposite of srt's read rules, where `allowRead` overrides `denyRead`. Here the current directory is writable but `.env` is not:

```json
{
  "filesystem": {
    "allowWrite": ["."],
    "denyWrite": [".env"]
  }
}
```